Hikers open a trail conditions app that has Claude Opus 4.7 look up closures on the web and return a JSON status for each route. The product owner wants every status linked to where the information came from. The developer finds a note on citations with web search in Anthropic's Structured outputs guide and adds it to the spec.

Before building on it, check the model. Structured outputs is the Claude API feature that constrains a response to a JSON schema, and that citations note describes only models later than Claude 5.5. It says nothing about Claude Mythos Preview or models numbered 5.5 or lower, Claude Opus 4.7 included. If the app needs what the note describes, it has to name a later model in `model` or in a `fallbacks` entry, because neither a model alias nor `fallbacks: "default"` moves a request with a schema there.